**Q: What document does the Claude Cookbook summarization walkthrough actually run on? And am I stuck with it, or can I try my own lease?**

"Summarization with Claude" (Claude Cookbook, August 7, 2024) demonstrates its techniques on a publicly available Sublease Agreement sourced from the sec.gov website. The Python code points to it with one variable:

```python
pdf_path = "data/Sample Sublease Agreement.pdf"
```

You aren't limited to that sample. To test another PDF, import it into the directory and change `pdf_path` to match, for example:

```python
pdf_path = "data/My Lease.pdf"
```

The same `pypdf` extraction and cleaning functions then process your file before it goes to Claude. If your lease exists only as copied text, skip the PDF handling altogether and assign that text directly to the `text` variable.